Diagnosing a broken OpenTelemetry export from the Claude API starts with one of two pieces of information: the most recent delivery error, or the reason the destination was disabled. The Claude Console keeps both behind a hover. Find the destination's **Delivery** column and move the pointer over its state; the error appears on **Failing**, and the explanation for why spans are no longer received appears on **Disabled**.